**How to plan a bulk translation worker in Go on the Claude API**

Suppose a travel site needs thousands of hotel descriptions translated, with no deadline tighter than "this week". Five planning steps cover the platform side.

1. **Pick the client library.** Anthropic publishes an official Go SDK. It first appeared in alpha on December 17, 2024, next to the Java SDK, which also started in alpha and reached beta on January 31, 2025. The Go SDK's first stable release came on May 22, 2025.

2. **Submit the work as a batch.** The Message Batches API, launched in beta on October 8, 2024, processes large groups of queries asynchronously and was priced at 50 percent less. Nobody is waiting on an individual translation, so asynchronous handling fits.

3. **Check the model name at startup.** The Models API, free of a beta header since December 17, 2024, lists available models, validates model IDs and resolves an alias to its canonical ID. Validating once catches a typo before it is copied into every request.

4. **Put shared text first, and plan cleanup.** If every request begins with the same style guide, prompt caching can reuse it; caching support in batches was optimized on January 10, 2025, to raise the cache hit rate. For cleanup, the Message Batches API has had a delete endpoint since December 19, 2024.

5. **Log which organization did the work.** Since February 10, 2025, all Claude API responses have carried the `anthropic-organization-id` header, which gives the organization ID tied to the API key in the request. Writing it to the worker's log exposes a deployment that picked up another organization's key.